A manufacturing company's Java team already reaches Claude through Amazon Bedrock. The tech lead now wants to build on Anthropic's agent offering through that same platform, but the SDK release pinned in the build dates from late November 2026 and does not support the combination.

The release to move to is version 3.16.0 of the Anthropic Java SDK (2026-12-01), which added support for Claude Managed Agents on Amazon Bedrock. Any pinned version below 3.16.0 needs raising first.

Two other changes arrived in that release. It added the `storage_not_ready` error code, which the team's error handling can check for. It also included a performance improvement in the client: the JSON schema of an output class or a tool class began to be derived only once. That change is relevant wherever the team describes outputs or tools with Java classes.